# Design note: eval output that works in any environment

An eval built with the claude-api skill may be reported in three situations. The runner's output should serve all of them without changes.

**Full viewer present.** `build-report.mjs` has ready-made rendering for artifacts: input PDFs and images, computer-use screenshots, generated HTML, SVG or plots, and files the model wrote. The runner only fills the attachment slots.

**Lite builder only.** `build-report-lite.mjs` is always extracted with the skill, and it renders no artifacts. Its `report.html` links to each trace file (the per-case transcript), and the reader opens the referenced files directly.

**No JavaScript runtime.** Without `node` or `bun`, neither builder can run. The deliverable is then a markdown table derived from `results.jsonl`, plus the trace file paths. It lists case, split and, per variant, the mean of the primary metric across reps with ok status, matching what `trajectory/scores.tsv` would contain. A variant is a version of the app under test, and a rep is one repeated run of a case. Hand-rolled HTML remains off the table here too.

**Decision on paths.** Each attachment's `ref` is written relative to the flow root, the `.claude/hillclimb/<flow>/` directory, regardless of builder:

```json
{"kind":"html","ref":"baseline/out/case_3.html"}
```

The full viewer renders the file at that path, and a reader of the lite report opens the same path by hand.

**Decision on additional views.** The lite report has no charts, and a user might want one, or a diff on the page, or a dashboard. When the request comes, the view is built as a separate page alongside the deliverable and never replaces it. We do not propose such pages before someone asks.